A segment table whose rows fail to add up to total revenue, allowing for rounding, loses its total row instead of going out with inconsistent math. Percentage columns labeled "% of Total" are expected to add to roughly 100%, and a document that displays enterprise value (EV) together with an EV/Revenue multiple must show a multiple close to EV divided by Revenue. These arithmetic checks come from Step 3b of the tear-sheet skill, which S&P Global's partner-built plugin provides in Anthropic's anthropics/financial-services repository.